**Distinguishing built-in, MCP and custom tool calls**

A client reading a Managed Agents session through the Claude API's beta stream can tell where a tool comes from by the type of its event. When the agent invokes one of its built-in tools, the call is a `BetaManagedAgentsAgentToolUseEvent` and the outcome a `BetaManagedAgentsAgentToolResultEvent`. When an MCP server provides the tool, the pair is `BetaManagedAgentsAgentMCPToolUseEvent` and `BetaManagedAgentsAgentMCPToolResultEvent`. A call to a custom tool shows up as `BetaManagedAgentsAgentCustomToolUseEvent`.